Threshold compaction has no separate summarizer setting. In this beta Claude Messages API feature, which summarizes older context once input tokens reach a trigger, the summary comes from the model specified in the request. A request that names `claude-opus-5-6` has Claude Opus 5.6 write its summary as well. Choosing a different model for that step, a cheaper one for example, is not an option.